Client-side pruning remains workable on Claude models that do not run the preserved-thinking check (the comparison of the conversation as sent). The client collapses bulky tool results into one-line extracts at natural boundaries, such as the completion of a work phase. Between prunes, the message array should stay byte-identical. Each prune then costs a single cold prompt-cache miss, whereas continual changes to the history would cause a new miss every turn.